A Managed Agents webhook is a notification that Claude Managed Agents (beta) delivers to your endpoint when a session changes state, which removes the need to poll. Setup and handling have three parts. You register the endpoint in the Console. Your receiver checks each delivery with HMAC verification. Because the payload is thin and does not carry the full details, the receiver then fetches those details in a separate request.